"Is there a way to extend this credential before it runs out?" asks a developer at a ski resort operator. The credential in question lets their on-site software pick up Claude's requests for lift-pass data, and its end date is three weeks away.

That credential is the connect token of an MCP tunnel in Claude Enterprise. It lets a tunnel client connect to the tunnel and receive the tunnel's requests. Its lifetime is 90, 180, or 365 days, selected when it's created.

Renewal means replacement. An Owner (Owner or Primary Owner) creates a new connect token for that tunnel in claude.ai, and the developer replaces the connect token in the deployment. Requests fail once the token expires, so the swap belongs before that date. Asking for 365 days leaves the longest gap until the next replacement.